**Q: Can a file in Anthropic's Files API be set to expire, and what happens once it does?**

Yes, a file can have an expiration, and it is optional. Anthropic's changelog describes the effect this way: after the expiration, "the file's content can't be retrieved through the API." An application that sets an expiration should therefore not expect to fetch that file's content through the API once the expiration has passed.

Anthropic added the option when the Files API (`/v1/files`) left beta and became a stable API. Page-based pagination for files arrived in the same change, and the Skills API and Enterprise user management moved out of beta alongside it.